The Claude API's beta Create Federation Issuer endpoint (`POST /v1/organizations/federation_issuers`), which registers a trusted OIDC issuer, accepts only an OAuth access token that carries the `org:admin` scope. That token can come from two places: the login command below, or a workload identity federation (WIF) rule. Admin API keys are not accepted on this endpoint.

```bash
ant auth login --scope org:admin
```